A finance partner for an engineering department is asked to propose monthly AI spending caps per person. Before drafting them, she looks for a company that manages the bill another way.

Ramp tries not to impose limits on how many tokens or dollars each individual spends, CTO Rahul Sengottuvelu said in Anthropic's Office Hours interview with Boris Cherny. The reason he gave is that Ramp wants people to be able to access any level of intelligence without limits. It works through other measures instead: defaults, using batch and flex APIs, and using cheaper models for automations when they are not human controlled. Sengottuvelu added that Ramp always expects to stay on the latest frontier, and for that reason it doesn't want features or people to overfit on a certain model's behavior.